**`signature_delta` under both `display` values**

`signature_delta` is the delta that finishes every `thinking` block in a Claude Messages API stream. The thinking `display` setting has no effect on this: with `"summarized"`, where the earlier `thinking_delta` events carry a summary, and with `"omitted"`, where their `thinking` strings are empty, the last delta of the block is a `signature_delta`. It contains a `signature` value, and the client must keep that value with the block it belongs to.